A marketplace for freelance designers wants to register descriptive information about its end customers with Anthropic, separately from the chats themselves. The developer asks how long those records last.

User profiles on the Claude API, managed at `/v1/user_profiles`, hold metadata about end customers. A profile contains no prompts and no outputs from Claude. The data you send is retained according to Anthropic's standard policy until you delete the profile.

Profiles are not eligible for zero data retention (ZDR), in either the Legacy or the EFS form, and the user profiles API is not a HIPAA-eligible service. An organization with HIPAA readiness enabled can still use profiles, provided that it keeps protected health information (PHI) out of the profile data it sends.